The standalone Claude Science app clears files that Claude made but didn't save as artifacts or into the user's folders. Some results of remote jobs fall into this group. Such files don't come over when app work is added to Claude at claude.ai/move-claude-science. If the results stayed on the user's cluster or server, they can still be copied from there.